Loose notes, a document, an outline or just a topic can be turned into a structured mind map without drawing it by hand. A user either describes the subject in a prompt, uploads a file, or pastes an outline, and the AI assistant produces an organized visual map. This works through the MindMeister MCP server, and only after the assistant has been authorized to use the user's MindMeister workspace.